Omar is prototyping a personal assistant for freelance photographers on the Claude API. A tester writes, "Remind me to send the wedding invoice on Friday." Friday passes and nothing happens. Omar searches his code and realizes that no part of it ever stored a reminder.

Claude did not store one either. As the reminder project in Claude Academy's "Building with the Claude API" course explains, Claude doesn't know how to set a reminder and has no built-in mechanism for it. The developer has to supply a custom tool, meaning a capability built into the application and offered to Claude. The course calls this one "set a reminder," and its job is to actually set the reminder in the system. Omar needs to build that tool for his app and give it to Claude. In the course project it sits alongside two other tools, which get the current date time and add a duration to it.